**Q: We switched outside counsel on a case. In the litigation-legal plugin's `matter-update` skill, that goes under Administrative, doesn't it?**

It goes under Stakeholder. The `matter-update` skill in the litigation-legal plugin of anthropics/claude-for-legal lists an outside counsel change, along with a new person being looped in, as a Stakeholder event. Administrative covers different things: an engagement letter executed, a budget adjusted or a hold refreshed. Two other event types in the skill's list are also useful to keep distinct. Strategy covers a posture shift, a settlement offer made or received, or an authority update. Risk re-assessment applies when the severity or the likelihood has changed.